Renaming a memory store after it has been attached to a Managed Agents session in the beta Claude API leaves the session's resource showing the old name. That happens because `name`, like `description`, is snapshotted when the store is attached, and later name edits do not propagate. The location of the store in the container, such as `/mnt/memory/user-preferences`, is not something the caller sets either: it is derived from the store's name and reported in the output-only `mount_path`.